An engineer at an online shoe retailer is building a scheduled pipeline that pulls competitor brand data every night. The build runner has no browser and nobody sits at it to click through a sign-in page.

For CI, the QuickDesign CLI (`@quickdesign/cli`) can skip the browser entirely and authenticate with a Supabase JWT, the signed token that identifies a QuickDesign user. There are three ways to supply it:

```bash
QUICKDESIGN_TOKEN=<supabase-jwt> quickdesign spy brands
# or
quickdesign login --token <supabase-jwt>
# or
cat my-token.txt | quickdesign login --token-stdin
```

The first form sets an environment variable in front of a single command. The second passes the token to `login` as a flag. The third pipes it in on standard input, here from a file named `my-token.txt`. Alongside `--token` and `--token-stdin`, the `login` command's CI flags also include `--timeout <ms>`, given in milliseconds.